**What's the difference between `granted-from` and `granted-to` on Zoom Revenue Accelerator teams?**

They are the two directions of additional team access. The "current team" is the one named by `{teamId}` in the path. According to the Revenue Accelerator API reference in the Zoom plugin of anthropics/knowledge-work-plugins, `granted-from` changes the access of the current team, and `granted-to` changes the access of target teams.

On `/zra/team/{teamId}/access/granted-from`, POST grants additional access to the current team (`AddSharedFromTeams`) and DELETE removes additional access from it (`DeleteSharedFromTeams`). On `/zra/team/{teamId}/access/granted-to`, POST grants additional access to target teams (`AddSharedToTeams`) and DELETE removes additional access from them (`DeleteSharedToTeams`). Each path lists only POST and DELETE.